A researcher at an open-source security group has three project ideas on her whiteboard and wants to know which kinds of work Anthropic's credits for open-source defenders are meant to support.

The Defender Advantage Fund (0xDAF), which Anthropic launched on August 21, 2026 with $35 million in Claude credits, named three areas of focus for its grants. The first is patching live vulnerabilities in widely used open-source projects. The second is automating scanning and patching in ways that other projects can replicate. The third is helping projects pursue more ambitious security approaches that make them resistant to whole classes of attack.

She can test each idea against that wording. A bug-fixing effort fits the first area when the project is widely used, and an automated pipeline fits the second when other projects could reproduce it.